Image input, multilingual capabilities and tool use do not force a developer toward any single current model on Claude Platform. Take an app that sends a photo plus a written question, and expects a text answer back. That pattern of text and image in, text out, works on the fastest model, Claude Haiku 5.5, and on the most capable one, Claude Fable 5.2. It works equally on Claude Sonnet 5.6 and Claude Opus 5.6, since all four current models support the same input, output, language and tool features.